**Q: If I run a Claude Code subagent in the foreground instead of the background, will it always have `Agent` and `ExitPlanMode`?**

No. These two tools follow the same conditions wherever the subagent runs, so switching between foreground and background changes nothing for them.

`Agent`, the tool for spawning subagents, is removed when the subagent is at the depth limit. A fork behaves a little differently there: the tool stays listed, but calling it returns an error instead of spawning anything.

`ExitPlanMode` is removed unless the subagent's `permissionMode` is `plan`.

Both removals happen even when you name the tool in the subagent's `tools` field, so listing it there doesn't bring it back.